# Worked example: tracing a queued Claude Tag session to a channel rule

An engineer mentions Claude in a Slack channel through Claude Tag and gets "Still waiting for available capacity — your request is queued and will start automatically." She asks her admin whether a fresh thread would go faster.

**Step 1: keep the thread.** The admin says no. The notice means her session was created and is waiting for compute to run it. A new thread would only queue a second session behind the first, whereas replies in the current thread are picked up automatically.

**Step 2: find the environment.** Channel sessions run on the environment or runner pool set on the nearest scope (such as the channel or its workspace) or by a matching channel rule, and on the organization's default environment when nothing is set. The admin opens the channel's page from the **Channels** tab. The line under **Environment** names a channel rule, so a rule sets the environment.

**Step 3: confirm the rule takes effect.** Slack Connect channels and channels with channel-only access don't use the environment from a rule. This channel is neither, so the admin opens the rule from the **Channels** tab. Had its page warned that the environment no longer exists or is limited to some members, the fix would be to choose another environment or **Inherit**. No warning appears.

**Step 4: read the wait correctly.** The rule's environment is self-hosted. There, the capacity notice means no runner has claimed the session, which stays in the environment's queue until one does. The admin investigates why no runner is claiming it, and the engineer's session starts once a runner does.